**Wrong name, address, or tax information on a Claude API invoice**

If a Claude API invoice arrives showing an outdated address, company name, or tax information, Anthropic can't correct it, since issued invoices can't be changed. Each one reflects the billing details on file at the moment of issue. The remedy works going forward: later invoices carry the new information once it has been entered in Console Settings > Billing.